No request can be sure in advance that a remote tool's picture will come through, even with `mcp-client-2026-11-21` in the `anthropic-beta` header. Avoiding the four cases where the Claude Messages API always leaves images out still leaves a second group of cases where it may do so, and those are given only as examples. A dashboard that renders Model Context Protocol (MCP) tool output should confirm that a block's `type` is `image` before reading it as one. This applies to every image delivered through the MCP connector, which is in beta.